**Getting a bare 404 from the Claude Tag API while setting up a Slack channel. No error code at all. Where do I look?**

Only some errors from the Claude Tag API (beta, Claude Enterprise) include a code, and when one exists it's in `error.details.error_code`. For a `404` without a code, check these:

1. The IDs in the request. For setup, these are Slack's workspace ID (starting with `T`) and channel ID.
2. The beta header, which should read `anthropic-beta: experimental-claude-tag-2026-10-21`.
3. Since you're setting up a channel, whether Claude's Slack app is installed and can see that channel.

The first two checks apply to any codeless `404`, while the third is specific to setup. If the channel is private, add Claude to it in Slack before you send `POST /slack_channels`.